**Once a new Agent Skill version is live, can I delete the old one to tidy up?**

Hold on to it. The rollback plan for Agent Skills depends on maintaining the previous version as a fallback. If the new version fails evaluations in production, revert immediately to the last known-good version.

Suppose `querying-pipeline-data` gets an update, and a periodic evaluation rerun in production fails. With the earlier version still maintained, the team points production back to it right away. Two other practices support this plan: production pins Skills to specific versions, and Skill directories are stored in Git, which provides history tracking and rollback capability.